Someone who wants to speak rather than type on a computer can use Claude to dictate in almost any app there. The same person can get Claude's help with writing and can have conversations translated out loud. Anthropic announced these abilities together in one product update on its Claude Resources page, titled "Talk instead of type with Claude in more apps and languages."